**My wrapper receives streams from both `create(stream=True)` and `messages.stream()`, and it branches on type. Which classes should it test for in the `anthropic` Python SDK 1.x?**

Test for a different class per origin. A raw `create(stream=True)` stream is an `anthropic.Stream` (`AsyncStream` for async code). An object from the `client.messages.stream()` helper matches `anthropic.lib.streaming.MessageStream` (`AsyncMessageStream` for async code).

```python
import anthropic
from anthropic.lib.streaming import MessageStream

if isinstance(x, MessageStream):
    ...  # from client.messages.stream()
elif isinstance(x, anthropic.Stream):
    ...  # raw create(stream=True) stream
```

Before 1.x, a compatibility shim let helper objects pass the `Stream` check and emitted a `DeprecationWarning`. Both are gone in 1.x, so `isinstance(x, anthropic.Stream)` or `AsyncStream` returns `False` for helper objects. Keep `Stream` only where the value really is a raw stream.